**Q: Is Workload Authorization Grant an Anthropic-only spec, or did other companies work on it?**

Several companies worked on it. Workload Authorization Grant (WAG), a standard for agent access to tools and systems, is proposed as an IETF draft, and its co-authors are engineers from five organizations: Anthropic, Defakto, Okta, OpenAI, and Ping Identity. Note the status: it is a proposed draft. Technically it builds on OAuth, which is the standard most apps already use to grant access. In its December 8, 2026 announcement, Anthropic encouraged developers of agent platforms and MCP servers to learn more about supporting WAG.